**Questions small bidders ask, answered from the grant-rfp-writer skill**

The answers below reflect the go/no-go reference of grant-rfp-writer, a skill in Anthropic's Small Business plugin. Go/no-go is the decision, made before writing begins, on whether to respond to a grant or RFP.

*Our nonprofit works with a local government. Does that make us eligible when only local governments are named?*
No. The reference says to read eligibility language literally, and its example, "Eligible applicants are units of local government," excludes the nonprofit that partners with one. A partnership is sometimes the answer, but that is a different bid and it has a different lead.

*The deadline is three weeks away. Is that three weeks to write?*
It is not. The advice is to count backwards from the deadline and include signature routing, a partner's letter of support, and an audit copy that someone has to locate.

*Which procedural item most often sinks a completed proposal?*
Among the compliance items the reference lists, portal registration kills more finished proposals than any other. Registering with SAM.gov and several agency systems takes days to weeks.

*Is it safer to bid on everything, in case a long shot comes in?*
The reference argues the opposite. It says to weigh cost to bid, meaning the honestly counted hours of preparation, against realistic probability. Small organizations, in its view, lose more to over-bidding than to under-bidding, "because every evening spent on a 5% chance is an evening not spent on a 40% one."